**Q: I'm new to this. I want Claude to click through some websites and fill in forms, nothing outside the browser. Do I need to set up a whole virtual desktop for it?**

You don't. Claude Platform has two related tools, and for work that stays inside webpages the browser use tool fits better than the computer use tool. Its member tools (the individual actions it gives Claude) read the page itself and act on it, and no full desktop environment is required. The computer use tool, declared as `computer_toolset_20260801`, gives Claude screenshots plus mouse and keyboard control of a desktop environment. Choose that one when the task reaches beyond webpages to the desktop, and pick browser use for your forms.